An upload helper built on the Files API already exists in a bike-share operator's codebase, and a junior developer plans to reuse it to send the fleet-maintenance playbook that their agent should follow.

That helper targets the wrong API for this job. The playbook is a custom skill for Claude Managed Agents (beta, header `managed-agents-2026-04-01`), meaning a directory with a `SKILL.md` file and any supporting files. Skill bundles upload directly to the Skills API and do not pass through the Files API. In the Python SDK the call looks like this:

```python
import anthropic
from anthropic.lib import files_from_dir

client = anthropic.Anthropic()
skill = client.skills.create(files=files_from_dir("fleet_maintenance"))
print(skill.id)
```

The returned `skill_*` ID is what the agent's `skills` array references. Amazon Bedrock is the exception, since agents there get skills from folders without the Skills API.